**My `Temperature` setting seems to do nothing through `IChatClient`. Bug?**

*I call Claude from .NET via `AsIChatClient()`, and since moving to the `Anthropic` package 13.0.0, changing the value has no visible effect.*

That is the intended behavior in v13 of Anthropic's C# SDK, the first major version to use Claude API version `2026-10-21`. The `IChatClient` adapters that `AsIChatClient()` returns now disregard three sampling options: `ChatOptions.Temperature`, `ChatOptions.TopK`, and `ChatOptions.TopP`. Moving from temperature to one of the other two won't help, because all three are ignored. You can remove those assignments from code that talks to Claude through the adapters, and revisit any logic that counted on them.